**I want to look at our organization's compliance settings from Node and maybe change them. What ID do I pass to fetch them with the Anthropic TypeScript SDK?**

None at all. `client.organization.complianceSettings.retrieve()` is called with no arguments, and it sends GET /v1/organizations/compliance_settings. To make a change, call `update` with a params object; it sends a POST to the same path, /v1/organizations/compliance_settings.

```ts
const current = await client.organization.complianceSettings.retrieve();
const changed = await client.organization.complianceSettings.update({ ...params });
```

The two methods share a return type, so both `current` and `changed` are `OrganizationComplianceSettings` values. Neither signature includes an ID argument, and the URL contains no ID segment.